When the signing identity of Claude Enterprise MCP tunnel releases changes, cosign needs a new `--certificate-identity-regexp` value, and it comes from the same place as the chart version and the three `sha256:` digests for the chart, gateway image and client image. The registry is the wrong place to read the version and digests, since an older signed release also passes the signature check. Take all of these values from the MCP tunnel releases page.